**Before showing the JSON to a user, ask what is still running**

An application keeps track of the async tool calls it has started, and that list answers an important question: is this reply the last word? If any call remains unfinished, the JSON just received from the Claude Messages API may be interim, as a turn can end with a call in flight. An alternative to checking the list is a schema field that reports whether the work is done. One of these checks is needed when structured outputs and async tools are used together.